The `exam-forecast` skill of the law-student plugin, in Anthropic's claude-for-legal repository, instructs Claude to finish with the next-steps decision tree defined under `## Outputs` in the plugin's CLAUDE.md. The tree is a list of options for what to do next, and Claude is to tailor them to the forecast it just produced. Its five default branches are draft the X, escalate, get more facts, watch and wait, and something else. The skill calls them "a starting point, not a lock-in", and the user makes the choice.